**Our history sanitizer runs on every model switch. Safe for Claude refusal retries?**

*It removes reasoning and connector blocks from past turns, since I assumed a different model shouldn't receive them.*

Turn it off for retries that redeem a fallback credit token. Fallback credit is the Claude API beta in which a refusal returns `stop_details.fallback_credit_token` and a retry on a fallback model redeems it. On that retry, three block types from earlier turns must stay where they are:

- `thinking`
- `redacted_thinking`
- `connector_text`

The API handles these blocks itself, so preparing them for the fallback model isn't your job. Stripping them also alters `messages`, which is one of the fields that must match the refused request. A differing message is reported with the reason `body_mismatch`.